The Get Spend Limit endpoint of the Claude API's beta organization API can be called from a shell with curl. The command below retrieves the spend limit (a cap on metered spend for one scope and period) whose ID is stored in `SPEND_LIMIT_ID`:

```bash
curl https://api.anthropic.com/v1/organizations/spend_limits/$SPEND_LIMIT_ID \
    -H 'anthropic-version: 2026-10-21' \
    -H "Authorization: Bearer $ANTHROPIC_API_KEY"
```

Authentication happens in the `Authorization` header, which carries the key from `ANTHROPIC_API_KEY` as a Bearer token.